**Q: What should a retail AI governance framework cover?**

A: Anthropic's Enterprise AI Transformation Guide for Retail says retail AI governance must address privacy regulations and consumer protection standards while still enabling rapid experimentation and innovation. The framework should address four areas: customer data privacy (including regulations such as GDPR and CCPA/CPRA), brand safety, accessibility, and advertising standards.

Two practical steps come with it. The guide advises working with your legal team to define requirements specific to your markets and jurisdictions. It also advises maintaining audit trails that show customers' consent status when personalizing experiences.